"Please remit by [date]" is the kind of single deadline sentence that marks a Firm reminder for an overdue invoice. At the other end, a line like "I know things get busy" serves as the one sentence of acknowledgment in a Gentle reminder. Between them, the Neutral reminder has no addition and keeps to the facts. These tone-specific additions to the email body are defined by invoice-chase, the skill in Anthropic's Small Business plugin that chooses a tone from each customer's payment history.